A real estate assistant keeps two lists: listings preloaded into the opening message, and neighborhood reports that its lookup tool returns later. When a citation arrives with index 1, the code reads position 1 of the tool list and hits an out-of-range error, because the tool returned just one report.

Both kinds of content reach `claude-opus-5-6` as `search_result` blocks on the Claude Messages API, and they share one numbering. The `search_result_index` field of a citation is 0-based and counts every `search_result` block in the order it appears in the request, across all messages and tool results. Where the block came from makes no difference.

With one listing in the first user message and one report in a later `tool_result`, the listing is `search_result_index: 0` and the report is `search_result_index: 1`. The fix is one combined list, filled in request order, that citations index into.